The subject of a Claude Tag identity token, carried in its `sub` claim, identifies exactly one agent. It takes this form:

```
wimse://identity.anthropic.com/org/<YOUR_ORG_ID>/agent/<AGENT_ID>
```

The organization ID is the segment that begins with `org_`, and agent IDs are `cagt_` IDs. Anthropic's sample gateway in the GitHub repository anthropics/claude-tag-wif-gateway-sample maps these subjects to principals, the identities in your own system, from a config file.